**Reading the reason in a refused display switch**

An analyst named Priya uses Claude Code through a launch script that a colleague wrote, and she doesn't know how it sets up her sessions. When she asks for the fullscreen display with `/tui fullscreen`, she gets a refusal like this one:

```text
Cannot switch renderers in this session — it has restrictions a restart can't carry over (permission rules set for this session only). Nothing was changed. Running /tui fullscreen in a session started without them switches every later session too.
```

Switching renderers restarts the Claude Code process. `Cannot switch renderers in this session` means that her session has restrictions Claude Code can't pass to the restarted process, so nothing was changed. The text in parentheses names the restrictions that Claude Code found, such as certain launch flags or session-only permission rules. Priya reads that part to learn what her colleague's setup applied.